**Any token we ever received for a person should work for revoking their Claude sign-in, right? Our cleanup job grabs the first row it finds.**

No, and that job can leave connections alive. In signing in with Claude, which is in beta, a sign-in with `offline_access` makes a sign-in connection between the person and your app. A token issued before the person's latest sign-in with `offline_access` doesn't end that connection when you revoke it.

Change the job to send the newest refresh token as `token`, or the access token that arrived with that refresh token. Either one ends the connection and all of its access and refresh tokens. Since each refresh replaces the `refresh_token`, and later sign-ins issue new tokens, keep track of which stored token is the most recent.